**Verifying unsupervised Claude Code runs**

Claude Code in Action, a Claude Academy course, gives a rule for checking unsupervised Claude Code runs: verify them in proportion to how little you watched them. A run that received little attention while it worked calls for more checking afterward. The course pairs this rule with hooks that gate turns on real test results.